**Q: I'm setting up Python to call Claude for the first time. What do I install, and where does my API key go?**

Install the Anthropic Python SDK, whose package name is `anthropic`:

```
pip install anthropic
```

Inside a notebook, use the magic command form instead:

```
%pip install anthropic
```

Your key goes in an environment variable named `ANTHROPIC_API_KEY`. With that variable set, import the package and create a client, the object through which you send requests to Claude:

```python
import anthropic

# Reads ANTHROPIC_API_KEY from the environment
client = anthropic.Anthropic()
```

Notice that `anthropic.Anthropic()` is called with no arguments here. The client picks up the key from `ANTHROPIC_API_KEY`, so you don't have to write the key into this code.